`actor.admin_api_key_id` identifies which Admin API key made a call to the Admin API, as recorded in the Activity Feed of the Claude Compliance API. Those calls appear under activity types other than `compliance_api_accessed`, so query the feed without that filter and match in your client. In Python:

```python
def admin_call_by(activity, admin_key_id):
    actor = activity["actor"]
    return (
        actor["type"] == "admin_api_key_actor"
        and actor.get("admin_api_key_id") == admin_key_id
    )
```

The ID has a different prefix from the same key's `api_key_id`.